Scheduled sessions in the Sentry triage Managed Agents quickstart need a Sentry credential of type `mcp_oauth` in an Anthropic vault. Obtaining it through a browser OAuth flow with PKCE, creating it and validating it is the job of `oauth_setup.py`. A different set of chores is common code: providing the client, loading env and `sentry-config.json`, doing lookups in `claude-lock.json`, and streaming events. Those belong to `managed_agents.py`.